**Q: Am I right that the Zoom plugin's SDK upgrade reference includes a ready-made Markdown layout for the plan?**

Yes. The SDK Upgrade Workflow in the partner-built Zoom plugin (anthropics/knowledge-work-plugins) provides an "Upgrade Plan" template for one product/platform. It lists the current version, target version and source RSS feed, then gives each hop (upgrade stage) its own block, and ends with a replacement map, risks and rollback.

```markdown
## Upgrade Plan: <product/platform>

- Current: <x.y.z>
- Target: <a.b.c or latest>
- Source feed: <rss_url>

### Hop 1: <x.y.z -> x.y+1.z>
- Release notes:
  - <url>
- Breaking/deprecations:
  - <item>
- Required changes:
  - <item>
- Validation:
  - <item>

### Hop 2: <...>
...

## Deprecated -> Replacement Map
- <old> -> <new>

## Risks
- <risk>

## Rollback
- <rollback step>
```